A Vee subscription is the stated requirement for asking Vee questions, from Claude, about people and work data. The questions concern the user's own data as held in Visier. This capability, along with its subscription condition, belongs to the Visier listing in the Claude marketplace, whose description ends with the words "Requires a Vee subscription."